A team deciding what Claude API rate limits to ask for needs to know how close its peaks come to the current limits and how much room remains for growth. The Claude Console answers that with two dedicated rate limit charts, which also help a team learn how to raise its caching rate. They appear together with the token and request charts on the Usage page (platform.claude.com/spending/api-usage).